Process Discernment, in the AI Fluency framework taught in Claude Academy's AI Fluency Framework Foundations course, is the assessment of how an AI arrived at its output. When you apply it, you look for logical errors, attention gaps and inappropriate reasoning. It is one of three types of Discernment, the framework's competency of thoughtfully evaluating AI, and its subject is the AI's approach to the task.